An agent in Claude Managed Agents (beta) that uses the `multiagent_20261001` type can start workflow runs, which suit jobs of many pieces, even if its configuration never mentions them: dynamic workflows default to on. When the agent's cost must be held down, or workflows are unwanted, switch them off explicitly in the `multiagent` block, as in this Python fragment:

```python
"workflows": {"type": "disabled"}
```

Otherwise, state the choice as `workflows: {"type": "enabled"}` and pair it with a sentence in the agent's `system` prompt that names the tasks for which a run should begin.